Neither a platform nor its end customer can switch on an Anthropic program alone. The customer's contribution is an Anthropic organization approved for the program, plus the act of connecting that organization to their user profile (the ID the platform sends with their Claude requests) in Anthropic's Verification Portal. The platform's contribution is the existing user profile, the URL that starts the connection, and, on some cloud platforms, linked cloud accounts. That URL, generated for the profile and handed to the customer, is the enrollment link.